The skill description improver is a separate script that belongs to the `skill-creator` skill in the anthropics/claude-plugins-official repository. It optimizes a skill's triggering, meaning when Claude chooses to use that skill. The instructions in `skill-creator` place it after the skill is done, as an optional further step, while noting that the order is flexible and the script need not come last.